**The `/hooks` detail screen in Claude Code 2.1.281**

`/hooks` is the Claude Code command for viewing hooks, and each hook has a detail screen. Before version 2.1.281 that screen always pointed at settings.json. The release of September 23, 2026 changed it to say what kind of hook was being shown and where to change it. In the same update, the hooks-disabled, safe mode and managed-hooks-only notices were each rewritten to say what was happening in one plain sentence.